**Anthropic PHP SDK 0.2.0**

Version 0.2.0 of the Anthropic PHP SDK (`anthropic-sdk-php`) was released on 2025-08-27, one day after version 0.1.0. Its single listed change renamed errors to exceptions, and it was marked as breaking. Code written against version 0.1.0 that refers to the SDK's errors by their old names is affected when upgrading.